Every Friday a community center volunteer runs a sing-along night, and the regulars keep asking for songs that he has only as full recordings with the lead singer on them. One regular also wants to record her own version of a favorite tune, and a teenager who helps with the sound desk would like an isolated voice to build a new mix around.

MegaScenes names these uses for its Vocal Remover plugin in the Claude marketplace. The plugin splits a song from a MegaScenes library into the instrumental and the vocals, and MegaScenes describes the result as "two files for karaoke, covers, practice and remixes." Karaoke matches the volunteer's Friday night, a cover is what the regular has in mind, and a remix is the teenager's project. The fourth purpose that MegaScenes lists is practice.